The `x-should-retry: true` response header doesn't trigger a retry for the create methods that the Anthropic Go SDK retries restrictively, such as `client.Beta.Agents.New()`. Those methods retry only on a 429 Too Many Requests response or a failure to connect, and they return every other error to the caller without another attempt. The Claude API might already have created the resource when a server error occurred, or when the connection dropped or timed out after the request was sent. Check whether the resource exists before calling the method again.